A young process engineer scrolled through a spreadsheet of bore diameters, decided the numbers were creeping upward, and plans to tell the quality manager so tomorrow. She wonders whether that impression is enough. The root-cause-capa skill in Anthropic's Claude for Manufacturing plugin says it is not, and holds Claude to that standard: every pattern check is calculated in code. Claude is to compute the control limits, compute the group comparisons, run the run rules, and then say in plain language what came out. The skill says this is not a stylistic preference. A statement that a process "was drifting," asserted from having looked at a data file, is the claim a quality manager will test first. The manager has a control chart, and an investigator whose chart disagrees and who cannot show the arithmetic is, in the skill's words, "finished in that room."